**Q: Which API gives me cloud sandboxes, and do I need to track a different support row per platform?**

Cloud sandboxes come through the Managed Agents API, and one row covers everything. For the Claude API, Claude Platform on AWS and Claude Models on Google Cloud (Anthropic managed), the entry is identical: API Managed Agents, status Beta, models all models.

In practice you define the sandbox configuration as an environment, then pass the environment's ID when starting a session. With the Python SDK:

```python
session = client.beta.sessions.create(
    agent=agent.id,
    environment_id=environment.id,
)
```

Each session then gets its own isolated sandbox, a fresh Linux container. The required beta header for the feature is `managed-agents-2026-04-01`.